HIPAA readiness is one of two data handling categories listed for prompt caching on Claude Platform, and the feature's status in it is Eligible. Prompt caching is the feature that lets the API resume from a cached prefix of a prompt. The endpoint to which this status applies is `/v1/messages`. The second category is zero data retention, for which prompt caching is also eligible, although there restrictions apply to Covered Models.